**When did Dreams pick up Claude Fable 5.2 support? And was it generally available by then?**

Dreams on Claude Platform added support for Claude Fable 5.2 (`claude-fable-5-2`) on November 9, 2026, the day Anthropic launched that model. Dreams was still labeled a research preview at the time.

The announcement named Claude Fable 5.2 only. Claude Mythos 5.2 came out the same day but wasn't mentioned for Dreams, so look at the Dreams supported models list before assuming it works there. Keep the model's own launch terms in mind as well: Claude Fable 5.2 required 30-day data retention and wasn't available under zero data retention unless Anthropic expressly authorized it.